`claude_insights_report_archived` is the Compliance API activity for the archiving of a Smart Report. Archiving hides the report from the organization's default report list. The action is taken by an organization admin or by the delegate who ran the report, a delegate being a member allowed to run reports on a limited scope. The `report_id` string identifies the archived report, as this fragment from GET `/v1/compliance/activities` shows:

```json
{
  "type": "claude_insights_report_archived",
  "report_id": "insr_01HX..."
}
```